**Moving a Python project from `anthropic` 0.x to 1.x with Claude Code**

Timeouts in version 1.x of the `anthropic` Python package are written with `anthropic.Timeout` rather than `httpx.Timeout`. Claude Code's bundled `claude-api` skill picked up this detail on August 21, 2026, when version 2.1.239 refreshed the skill's Python reference for 1.x. A developer whose Python project still depends on `anthropic` 0.x gained a migration command in the same version. The command to run inside Claude Code is:

```
/claude-api upgrade
```